# Five mistaken beliefs about the Anthropic TypeScript SDK

**"With `logLevel: "off"`, the console stays empty."** That level suppresses log messages, but deprecation warnings can show up at every level, `'off'` included. For a deprecated model or a deprecated `thinking` setting, the SDK calls `console.warn`, and configuring a custom logger doesn't reroute those warnings.

**"SDK log lines are safe to parse for alerts."** Every log message exists for debugging only. A new release may alter both what a message says and how it's formatted, so a parser written for one release can break on the next.

**"A `timeout` only limits how long an attempt takes."** It has a side effect. The SDK normally refuses a non-streaming Messages request whose `max_tokens` exceeds 21,333, and any `timeout` value, client-wide or per request, disables that refusal. Use it for this purpose only if you can neither stream nor reduce `max_tokens`, since some networks might drop an idle connection and leave the request failed or timed out without a response.

**"My code has to send `anthropic-version`."** The SDK adds this header itself, using the API version for the SDK's major version. An override is possible per request, but it might produce incorrect types and other unexpected or undefined behavior:

```typescript
await client.messages.create(
  {
    max_tokens: 1024,
    messages: [{ role: "user", content: "Hello, Claude" }],
    model: "claude-opus-5-6"
  },
  { headers: { "anthropic-version": "My-Custom-Value" } }
);
```

**"Every call supports `.asResponse()`."** This method, which returns the raw `fetch()` `Response`, belongs to the `APIPromise` that most methods return. The beta helper `client.beta.messages.toolRunner()` returns something else, so `.asResponse()` is unavailable there. SDK middleware is how you read that helper's response headers.